**Q: If I deny web search through `access_policies` in the Claude Office add-in, code execution keeps working, right? And what other features can I switch off?**

Yes. The `web_search` action slug gates the built-in web search and web fetch tools and the user-facing web-search toggle, and code execution is unaffected.

Other slugs for a statement's `action` field include:

- `addin.access`, the kill switch that decides whether the add-in runs at all on the open document.
- `file.upload`, which decides whether a file may be attached to the conversation.
- `skills.authoring`, which covers creating, editing and uploading skills. Running admin-provisioned skills is unaffected.
- `thumbs`, which covers thumbs up/down response feedback and the follow-up prompt.

```json
{ "effect": "deny", "action": "web_search" }
```